If a custom tool's code raises an exception and the client sends nothing back, the call remains open, because only a result closes it. A Python client for Claude Managed Agents, which is in beta, avoids this by catching the exception and describing the problem in text. That text travels in a `user.custom_tool_result` event whose `is_error` field is `True`. Below, `run_deploy` stands for the tool's code and only the failure path is shown.

```python
try:
    text = run_deploy(tool_input)
except Exception as error:
    client.beta.sessions.events.send(
        session_id,
        events=[
            {
                "type": "user.custom_tool_result",
                "custom_tool_use_id": call_id,
                "content": [{"type": "text", "text": f"Deploy failed: {error}"}],
                "is_error": True,
            },
        ],
    )
```